**Q: How can I verify ahead of time that Auto mode will survive the February 2027 change on our Amazon Bedrock setup?**

Confirm that your provider reviews Claude's actions. Claude Code's built-in safety check, which covers actions that the provider doesn't review, ends on February 16, 2027, so finish the test before then.

In Claude Desktop on 3P with Amazon Bedrock, follow the "Test Auto mode checks on one device" procedure, starting at the step **Start a Code session in Auto mode**. Repeat it for each model that your users can select. The test passes when the diagnostic report shows a `verdict` line and doesn't show a `no_verdict` line. Both conditions must hold.

Skip any instruction about the **Server-side Auto mode checks** setting, which has no effect with Amazon Bedrock.